Stateful sessions in Claude Managed Agents (beta) hold on to more than the current exchange. A session, the running instance of an agent, keeps a persistent filesystem and its conversation history across multiple interactions. The service also stores the event history, meaning the user turns, tool results and status updates exchanged with the agent, and an application can fetch that history in full.